Yuki has forty minutes between client visits and a list of café names that means little to her as text. Her habit is to retype each name into a navigation app to see which one is closest. The Claude iOS app can skip that step, because locations that Claude suggests can be displayed on an interactive map.

She asks, "Show me coffee shops within walking distance on a map." Tapping any location on the map brings up more details. Selecting one opens it in Apple Maps for navigation, with turn-by-turn directions. Since this request depends on where Yuki is, Claude needs permission to access her location. The iOS app integrations are supported on all Claude plans, but members of Team or Enterprise plans can't access the location tool at this time.